**Process the data, offer alternatives, or ask again later**

A Model Context Protocol (MCP) server that requested user input through elicitation should match its next step to what the user did. Asking again at a later point is an example of a suitable reaction to a dismissal, which arrives as `action: "cancel"`. Offering alternatives suits an explicit refusal, which arrives as `action: "decline"`. Processing the data the user submitted is the reaction to `action: "accept"`. These three values make up the three-action response model of elicitation in the 2026-07-28 MCP specification.